# True or false: request behavior in the Anthropic Rust SDK

Five statements about the beta Rust client for the Claude API follow, each with its answer.

**1. "A plain `create()` call works for any `max_tokens` value."**

False. Replies with a large `max_tokens` must be streamed, or the SDK returns an error. A request built with `.max_tokens(64_000)` belongs on `create_stream()`.

**2. "Streaming forces the program to handle each event."**

False. The event loop is optional. These two lines stream the request and return only the completed message:

```rust
let stream = client.messages().create_stream(params).accumulate().await?;
let message = stream.final_message().await?;
```

**3. "Dropping an unfinished request cancels it."**

True. The rule covers streams and every other request that is still in progress.

**4. "The HTTP status alone decides whether the SDK tries again."**

False. If the response carries an `x-should-retry` header, set to `true` or `false`, the SDK follows it and sets the status aside. A 5xx response marked `false` is therefore not retried. When a retry does happen, the wait lasts as long as `retry-after` specifies, and otherwise the SDK applies a short exponential backoff.

**5. "The retry count can only be set when the client is built."**

False. `max_retries()` exists at two levels. On the client builder it changes the default for all requests, and a value of zero turns retries off. On an individual call it configures that request alone.

```rust
// All requests from this client:
let client = ClientBuilder::from_env().max_retries(0).build()?;
// A single request:
let message = client.messages().create(params).max_retries(5).await?;
```